**Checklist for the first request of an async tools conversation**

Several choices have to be settled before a Claude Messages API conversation with async tools begins. Async tools are calls that your application first answers with `status: "running"` and completes later with a late result, a second `tool_result` for the same call.

1. **Decide whether mid-run reports must be displayed.** Claude can report on a finished call and then call the wait tool for another one. That report is text before a tool call, which on some models can come back as a `thinking` block and not as `text`. If your product has to show it, plan for a tool that sends the user a message, such as `send_to_user`. Anthropic's sample definition isn't tied to one model.
2. **Put both tools in `tools` from the start.** The message tool is declared on the first request, the same as the wait tool.
3. **Explain the tool in the system prompt.** Tell Claude to use it for those reports, and to answer in ordinary text when no call is running.
4. **Leave room in the context window.** With the wait tool in `tools`, the API might add a short paragraph to the system prompt. It occupies context, but it isn't counted as input tokens.
5. **Budget input tokens for added text.** The API attaches short text of its own to running results and late results, and that text does count toward input tokens. A late result also costs one or two extra tokens per line of your output.
6. **Write no code for the added text.** Your application doesn't author it and doesn't parse it, whether it sits in a result or in the system prompt.

Item 1 improves the odds that a report reaches you. Claude can still write text and then call `wait`.